Graph, the developer productivity product from LaunchNotes built on Claude in Amazon Bedrock, has a goal that CEO Tyler Davis stated in Anthropic's LaunchNotes case study: "Our goal is to help engineering managers anticipate and prevent problems before they escalate." Davis also described what the product does for those managers: "Graph transforms hours of manual analysis into instant insights."